The cap of 25 child threads per Claude Managed Agents (beta) session has an exemption: threads created for a dynamic workflow run aren't counted toward it. Those threads otherwise resemble child threads in that you can list, read and stream them. A run has a thread limit of its own, and going over that one ends the run with `result.error.type` set to `thread_limit_error`.